At two in the morning, an on-call engineer is staring at dashboards that all look healthy, yet the company's AI agent gave a customer a strange answer. No stack trace explains it.

Anthropic's guide "Building effective AI agents" explains the difficulty: AI systems are non-deterministic and their reasoning is opaque. Standard practices such as structured logging, centralized monitoring and distributed tracing are not the whole answer, because AI applications raise observability challenges that traditional application performance monitoring tools weren't designed to handle. When an agent fails or behaves unexpectedly, the engineer needs visibility into prompt chains, model decision paths, retrieval contexts, token consumption and the entire reasoning workflow. Debugging means finding out why the model made specific decisions and how context flowed through multi-step reasoning chains, in addition to what happened.